**The engineering lead's sequence of work**

The engineering lead is the coordinator in a Claude Managed Agents (beta) multiagent session that has specialist agents on its roster. It starts by making the code change itself. Next it sends one review brief to several read-only reviewer threads and a self-contained brief to a test writer. When the reports return, the lead removes duplicate findings and checks each remaining one against the code. The fix and the summary are not delegated: both stay with the lead.